**Advisor `caching`: a threshold of three calls**

`caching` is an option on the advisor tool, the beta Claude Messages API tool (type `advisor_20260301`) through which a faster executor model gets strategic guidance from a higher-intelligence advisor model. As a cost-control rule, switch it on only for conversations in which the advisor is expected to be called three or more times. When one or two consults are the likely total, leave `caching` disabled.